**The latest release as a troubleshooting baseline**

The latest release of self-hosted Claude Managed Agents is what you should be running before you troubleshoot anything else, so confirming the release is step one. There is an exception for work in progress. If you are partway through an upgrade or partway through a rollback, this first step doesn't apply to you.